`agent_toolset_20260401`, the agent toolset in Claude Managed Agents (beta), can pair an `always_allow` default with an `always_ask` override for `bash`. With that combination, calls to the other tools in the toolset run without a check, and each bash command waits for your approval first. Pass the Python value below as `tools` when you create the agent:

```python
tools = [
    {
        "type": "agent_toolset_20260401",
        "default_config": {
            "permission_policy": {"type": "always_allow"},
        },
        "configs": [
            {
                "name": "bash",
                "permission_policy": {"type": "always_ask"},
            },
        ],
    },
]
```